A project-management tool offers an assistant that should remember how each user likes status reports written. Until now the developer has pasted saved preferences into every new conversation by hand. A Claude Managed Agents memory store (public beta) holds such text across sessions, and creating one takes a single call. In Python:

```python
store = client.beta.memory_stores.create(
    name="User Preferences",
    description="Per-user preferences and project context.",
)
print(store.id)  # memstore_01Hx...
```

The returned `store.id` begins with `memstore_`, and it identifies the store when attaching it to a session through `resources[]`. The `description` is passed to the agent to tell it what the store contains. Other services in the company's stack can make the same call: TypeScript uses `client.beta.memoryStores.create({...})`, and Go uses `client.Beta.MemoryStores.New(ctx, ...)`.